Build 42 of a marina's berth-booking plugin stalled at its automatic check, and the on-call developer fears that dock staff have lost the tool. She also has build 43 ready.

In a release pipeline on Claude Platform's Plugins API, the plugin is already pinned when a new build arrives, so it serves a version only when someone chooses it. Members keep the served version while the content scan blocks build 42.

To check that build again, a later run skips the upload and begins at the step **Check the new version's scan**, using the version ID she kept. Any upload she makes, including a fix for build 42, goes in as the next build. Nothing prevents her from uploading build 43 or later ones in the meantime. After she promotes a later build, she stops checking build 42.